**Matching a generated prompt to the desired output format**

One way to make a generated prompt template fit a particular output format is to edit the example inputs and outputs in it, where they are present. Claude writes such examples only in some cases, and their purpose is to give itself clear direction on the kinds of answers it believes the user is after. Anthropic described this on May 20, 2024, when it announced the prompt generator in the Anthropic Console.